**I've sorted out the npm and pip side of Anthropic's pptx skill, but I suspect it also leans on some standalone programs. What else does it expect?**

Two more tools are on the dependency list of the pptx skill in the anthropics/skills repository. One is LibreOffice, whose command is `soffice`. The skill says it is auto-configured for sandboxed environments through the script `scripts/office/soffice.py`. The other is `pdftoppm`, which comes from Poppler.

Both appear when the skill renders slides as images for visual inspection:

```bash
python scripts/office/soffice.py --headless --convert-to pdf output.pptx
pdftoppm -jpeg -r 150 output.pdf slide
```

LibreOffice, called through `scripts/office/soffice.py`, converts the `.pptx` to a PDF. `pdftoppm` then turns that PDF into one JPEG per slide.